Tomás, a student, copies an assignment description from a web page into Claude Code and presses Enter. A message about removed characters appears, and he can't tell whether Claude got his question.

Claude Code strips invisible Unicode characters, such as zero-width spaces, when Enter is pressed. It then either sends the cleaned prompt or puts it back for review, and the notice tells Tomás which:

- `Removed 3 invisible characters from your prompt`: he checks the input box. If it is empty, the prompt went out without those characters. If the prompt is still there, it wasn't sent, and he presses Enter again.
- `Removed 3 invisible characters · review your prompt · enter to send`: nothing was sent. He reads the cleaned prompt in the input box, and Enter sends it as shown.

Tomás sees the second form, reads the text, and presses Enter.